**Onboarding note: preparing chart-reading cases for review**

Our Claude-powered app answers questions about chart images, and we improve it with the eval hill-climbing loop (`/claude-api hillclimb`): run a fixed eval, read the failures, change one thing, run again. Reviewers can only judge a case if its `results.jsonl` row shows them what the model saw. Here is one row:

```json
{ "prompt_id": "case_17", "rep": 0,
  "prompt": "Which quarter had the highest revenue in this chart?",
  "tags": ["bar-chart", "hard"],
  "attachments": [
    {"kind": "image", "ref": "baseline/inputs/case_17.png", "alt": "revenue chart"}
  ],
  "meta": {"chart_set": "batch-2"},
  "grade": {"pass": 1},
  "model": "claude-opus-5-6",
  "usage": {"input_tokens": 1200, "output_tokens": 480} }
```

Write the whole question into `prompt`, never a shortened version, because the report shows that text. Order matters in `tags`: the first element is the primary grouping key, so this case is grouped under `bar-chart`. Swapping the two tags would group it under `hard`.

The chart goes in `attachments`, an optional list whose items have a `kind` (`"image"`, `"file"` or `"url"`), a `ref` and an optional `alt`. The full report viewer shows them alongside the prompt. The lite report does not render them, so keep each `ref` relative to the flow's root directory, where people can open it. Anything else worth seeing, like our batch label, fits in `meta`, an arbitrary dict surfaced in the transcript header.

Please keep every round's `traces/` directory, with one transcript file per repetition. The analyzer that proposes the next change reads those files between rounds. Comparing `baseline/traces/case_17_rep0.json` with `v2/traces/case_17_rep0.json` shows it precisely how the behavior on this chart shifted.